**Q: I'm used to chatting with Claude on my own. If I tag it in a Slack channel, is that conversation just between the two of us too?**

No. With Claude Tag, Claude is a member of your Slack workspace, and when you tag it in a channel, everyone in that channel can see the exchange and join it. That is one of the differences from a solo chat with Claude. Who "everyone" covers depends on the channel: a public channel is open to anyone on the team, while a private channel is for a specific group. If you want a conversation between only you and Claude inside Slack, use a DM, which Claude Tag also supports.